**Rolling file handling out to a car dealership's two agent environments**

A dealership group runs self-hosted Claude Managed Agents on Kubernetes, with one sandbox environment for sales and another for the workshop. Both should exchange files with their agents through the Files API, which is in preview.

Copying is switched on separately for each environment. First, the `cma-filesync` copying image must be pushed, and every sandbox image built with the release archive's scripts and `ant` version, since new pods on earlier images can't run any session. Then each environment's sandbox values file gets `sandbox.files.enabled` set to `true`, and its chart is upgraded from the top directory of the running release's archive:

```bash
helm upgrade cma kubernetes/chart --namespace cma -f cma-values.yaml --wait
```

Sales and workshop each substitute their own Helm release name, namespace, values files and any `--set` options. Sessions that already have a sandbox don't get copying, so staff start new sessions to use it.